**Q: We're planning a company-wide agent platform. How should we decide what to build first?**

Let real use cases drive the decision. Anthropic's article "Don't let infrastructure slow down your agent build," dated December 14, 2026, recommends prioritizing value over building a holistic system that covers all use cases. It describes one then-recent engagement in which a customer asked Anthropic for help with agent platform infrastructure. Anthropic and the customer agreed to pick a few real agent use cases first, and to use those cases to decide and validate the platform work.